A smaller response body from the Claude API does not always mean fewer tokens used. When a web fetch runs inside code execution, what Claude reads is the code's output, and the nested fetch result blocks are not what it reads. Removing those blocks therefore has no effect on token usage. This is the case when `response_inclusion`, a parameter of `web_fetch_20260318` and later versions, is moved from its default `"full"` to `"excluded"`.